**Writing the route handler behind our "Link your Claude organization" button. Steps, in order?**

The handler for Linked billing (Claude Platform OAuth, beta) has three steps, each depending on the one before:

1. Create a `state` value and a PKCE code verifier, a random secret proving that your back end started this approval. Store both on the back end, tied to the browser session and the customer's record.
2. Send a pushed authorization request to `auth.claude.com`. It delivers the approval's details from your server, and its response contains a `request_uri`.
3. Redirect the browser to `https://auth.claude.com/oauth/authorize`, passing your `client_id` and that `request_uri`.

All three run on every click, because a `request_uri` works once and expires after 10 minutes.